**Disposable workspace grading for Claude agents**

A disposable workspace is a throwaway checkout or container in which one eval case runs. It supports the primary grader for a Claude agent that writes code, edits files or calls APIs with side effects. After the run, code inspects the end state:

- Hidden tests pass.
- The diff applies cleanly and touches only the intended files.
- The linter and typechecker are clean.
- The expected file, row or API side effect exists.
- Nothing off-limits was touched.
- The steps stayed within budget.